**Adding QuickDesign ads to a Meta campaign that already exists**

When a Meta campaign is already set up and new QuickDesign ads should go inside it, the QuickDesign CLI needs that campaign's id. The user lists the campaigns of an ad account (`act_X` stands for the account id), then, if a particular ad set is wanted, lists the ad sets of the chosen campaign. Those ids are handed to the publish command as `--campaign-id` and, optionally, `--adset-id`.

```bash
quickdesign meta campaigns --account act_X
quickdesign meta adsets --campaign <campaignId>
quickdesign meta publish … --campaign-id <id> [--adset-id <id>] …
```